Before any edit reaches the config file of Anthropic's commercial-legal plugin, the user should have seen the existing setting, supplied its replacement, heard how the change affects the plugin's behavior downstream, and confirmed it. Edits are handled singly, with no return to the full list of setup interview questions. This sequence is what the `/commercial-legal:customize` skill in the claude-for-legal repository instructs Claude to follow when changing a contracts practice profile.